To ensure that patient data never left its secure environment, Banner Health deployed Claude inside its own AWS infrastructure. The health system had built its stack with Amazon Bedrock, where Anthropic's models are readily accessible, according to Chief Technology Officer Mike Reagin. Less than 30 days after the project was approved, Banner's technology teams had a functioning proof of concept of the platform known as BannerWise.